**My try/except never catches advisor failures**

*Hi! I wrapped the call expecting an HTTP error when the advisor is overloaded, but it seems to slip through. What am I missing with the Claude API advisor tool (beta)?*

There are two separate failure channels. A failed consultation is reported inside the response: the `advisor_tool_result` block's `content` is an `advisor_tool_result_error` object.

```json
{"type": "advisor_tool_result_error", "error_code": "overloaded"}
```

Seven `error_code` values exist: `overloaded`, `too_many_requests`, `unavailable`, `model_not_found`, `prompt_too_long`, `execution_time_exceeded` and `max_uses_exceeded`. The last one means the per-request `max_uses` cap on the tool definition was passed.

An invalid pairing of executor (request `model`) and advisor (tool `model`) behaves differently: the request itself fails with `400 invalid_request_error`. Handle both the 400 and the in-block error.